**`system` versus a prefill: what each one guarantees**

The `system` field of a Claude Messages API request holds the system prompt, where a developer can ask for a format or a direct answer. Such an instruction gives no guarantee about how the response starts. A prefill does, because it is `assistant` text placed last in `messages` that Claude continues, but only Claude 4.5 and earlier models accept it. Whenever an instruction replaces a prefill, the code should check the text that comes back.